Nothing in a recommended starter pack of legal skills is to be installed until the user says yes. To make that decision possible, Claude is instructed to display the description from every recommended skill's SKILL.md file, and the user then selects which ones to take. This consent step is set by the cold-start-interview skill of the legal-builder-hub plugin, published in the anthropics/claude-for-legal GitHub repository.